**Q: I was browsing Anthropic's cwc-workshops repo on GitHub and saw a folder called research-desk. What is it, and is it something they keep up to date?**

The Research Desk is a hands-on workshop for Claude Managed Agents. It lives in the `research-desk/` directory of anthropics/cwc-workshops, the repository of materials from Anthropic-run Code with Claude workshops. In it you build an equity research desk: a set of agents that read SEC filings using the `edgartools` library, operated through a web console that you host yourself.

It is not kept up to date. The README labels it workshop sample code, "Not maintained and not accepting contributions," and the cwc-workshops repository as a whole carries the same notice.